**Q: Can Claude Haiku 4.5 do programmatic tool calling? It accepts the code execution tool, so I'm guessing yes.**

According to Claude's Models API, no. Accepting the tool and letting the code call other tools are separate checks, and Claude Haiku 4.5 passes only one:

| Field | What it reports | Claude Haiku 4.5 |
| :-- | :-- | :-- |
| `server_tools.code_execution.supported` | The model accepts at least one version of the code execution tool | `true` |
| `code_execution.supported` (top level) | Code run in that tool can call the request's other tools | `false` |

The second row is the one that corresponds to programmatic tool calling. For any model you're evaluating, read the top-level `code_execution` entry in `capabilities` when your design depends on executed code calling your tools.